Retrieval Augmented Generation (RAG) trades simplicity for scalability and efficiency. Implementing it properly on the Claude API takes more upfront work, since documents must be split into chunks and searched for relevant pieces. In return, RAG makes it possible to work with document collections that would be impossible to handle with simple prompt stuffing, the practice of placing all the text in the prompt to Claude.